**Q: New clinic student here. Can someone walk me through what happens between typing the draft command and getting a document back?**

After loading the clinic's configuration, the draft skill in Anthropic's legal-clinic plugin (claude-for-legal repository) tells Claude to work in this order. It matches the document type you asked for to a template. It gathers facts from the case notes, flagging what is missing and never guessing. It applies the formatting of the clinic's jurisdiction. It drafts with three kinds of inline flags: `[FACT NEEDED]`, `[VERIFY]` and `[UNCERTAIN]`.

The output then carries three things besides the text: a prominent label saying the draft is AI-assisted, a review checklist for you as the student, and supervision routing, which directs the draft into the clinic's supervision process.